**Open Targets in the Claude marketplace**

Open Targets is a connector in the Claude marketplace, listed with the description "Drug target discovery and prioritisation platform." The listing calls the connector an MCP and says that it provides a purpose-built interface and instructions to access and interpret the data and analyses in the Open Targets Platform. Two things therefore share the name: the Platform, which holds the data and analyses, and the connector, which offers a way to reach and interpret them.

The Platform is concerned with potential therapeutic drug targets. According to the marketplace listing, it is a comprehensive tool that supports the systematic identification of such targets and their prioritisation. It integrates publicly available datasets, and from them it builds target-disease associations and scores those associations.

Associations are one part of what the Platform brings together. The listing says that it also integrates relevant annotation information about targets, diseases/phenotypes, drugs, variants, GWAS and molecular QTL studies, and credible sets. The most relevant relationships of these entities are integrated as well.

Targets and diseases thus appear twice in the listing's account of the Open Targets Platform. They are the two sides of the scored associations, and they are also among the subjects of annotation, next to drugs, variants, the two kinds of study and credible sets.